**`files.export` targets for Google Sheets**

`files.export` in the Google Drive API v3 converts a Google Sheets file (MIME type ending in `apps.spreadsheet`) to one of six formats, according to the google-drive-api skill in Anthropic's claude-tag-plugins repository:

```
text/csv                 (first sheet)
text/tab-separated-values
application/pdf
application/zip          (HTML)
application/vnd.oasis.opendocument.spreadsheet
application/vnd.openxmlformats-officedocument.spreadsheetml.sheet   (.xlsx)
```

One limit applies to CSV: a `text/csv` export contains only the first sheet of the spreadsheet. The `application/zip` option packages HTML.